An auditor checking a generated wiki notices that a detail he expected on the main company's page is missing, and he asks whether something broke. In the knowledge-wiki quickstart from Anthropic's claude-quickstarts repository, this kind of loss is a known trade-off. The agents that build the wiki on Claude Managed Agents write directly onto shared pages, and now and then one overwrites another's work. The quickstart's authors put the effect at about 5% of the lines filed to the busiest entity page losing content. They accept it deliberately. A shared page brings figures from different documents into one place, and there agents can flag where the documents disagree. The auditor should read the busiest entity page knowing that roughly one filed line in twenty may have lost content.